**Textbook passage: talking to an agent during a long tool call**

Some tools take a long time, and a user's next request does not always depend on them. Someone who has asked a release agent to deploy may want a release note drafted right away. Async tools in Claude Managed Agents (beta, header `managed-agents-2026-04-01`) serve this situation: the client can send messages to the agent while a slow custom tool, meaning a tool that the client itself executes, is still at work. The tool's definition needs no change.

The Python tutorial client shows the pattern in three moves. It launches the `deploy` tool once the event for that call arrives, it requests the release note in the meantime, and it delivers the deploy result when that result is ready.

Such a client cannot treat every idle event as the finish. A session can go idle with the stop reason `requires_action`, which means that a call waits on the client and the turn is still open:

```python
case "session.status_idle":
    if event.stop_reason.type != "requires_action":
        print(f"Session idle: {event.stop_reason.type}")
        break
```

The condition excludes one value and lets the rest through. The printed line therefore carries whatever other stop reason the `session.status_idle` event names, which may be `end_turn` or something else.

Two changes separate this teaching program from application code. The first is to replace `run_deploy`, a stand-in function that sleeps for 2 seconds and returns "Deployed to staging.", with your own code. The second is to handle failures, for example an event stream that ends early. The program also ignores each call's permission outcome, so it belongs only with tools on `always_allow`, the default for custom tools created through the API.